**Four shortcuts to refuse when Keycloak accepts Managed Agents grants**

Administrators who connect Keycloak to a self-hosted Claude Managed Agents deployment, which signs workload authorization grants for its agents, may be tempted by these shortcuts.

**"A redirecting URL and loosely synced clocks are fine."** Keycloak must be at an `https` URL with no redirect, and its clock and those of the deployment's servers must be less than 30 seconds apart. Clock drift can be the cause when a call that should work gets an `answer` of `invalid_client` or `invalid_grant`. The deployment's issuer URL and key set file, and the MCP server's exact URL and scope names, must also be on hand before setup.

**"One realm can cover all our MCP servers."** Keycloak doesn't check `resource`, so a realm is limited to one deployment's agents and one MCP server with one tenant. Sharing lets one MCP server obtain a token that another accepts. Each further server or deployment gets a realm of its own.

**"The audience mapping should point at the MCP server."** The **Custom audience mapping** on the **Advanced** tab of the deployment's client maps the deployment's identity provider to the realm's issuer URL, for example `https://keycloak.example.com/realms/tickets`.

**"The client policy is optional hardening."** It stands in for the `typ` check that Keycloak lacks. Only grants carry the `platform` claim, so the realm requires it. A client profile's `jwt-claim-enforcer` executor restricts the value to `managed_agents`, and a client policy applies the profile, with the provider listed in its `identity-provider-alias` condition.